Failed calls from a fantasy football recap generator are grouped on an internal dashboard, and a new cluster puzzles the developer. The messages say "thinking is disabled", yet the generator never sends `"disabled"`. It runs Claude Sonnet 5.5 with `"thinking": {"type": "between_tools"}`, which is how that model turns thinking off.

The wording is broader than it looks. In Claude API errors about turning off thinking, the phrase "thinking is disabled" covers `"between_tools"` requests as well, so those messages do describe the generator's calls.

For the dashboard's grouping rule, the useful detail is the status and type. Errors about the `"disabled"` and `"between_tools"` thinking types arrive as HTTP 400 responses of type `invalid_request_error`. The developer can file them under that type and read the message text to see which setting has to change.